# Decision guide: roster, dynamic workflows, or neither in Claude Managed Agents

An agent in Claude Managed Agents (beta) can delegate through a roster (`subagents.predefined_agents`, a list of agents it hands tasks to) or through dynamic workflows (programs it writes that run many agents in phases in the background). Both belong to the `multiagent_20261001` block, which Amazon Bedrock does not accept. These questions sort most designs.

**Is the agent simple or single-step?** It needs neither mechanism. The same is true of an agent that answers one question at a time when answering involves no fan-out, such as a tutoring solver.

**Does it answer one question at a time but delegate the reading to copies of itself?** A roster with workflows disabled fits. Because workflows are on by default for this type, the block has to say `workflows: {"type": "disabled"}`.

**Are there well-scoped tasks for cheaper workers or specialists?** A roster lets each of them keep its own system prompt and tools and work in a separate session thread that you can list and stream. An advisor, a model consulted mid-turn, may sit alongside. A requested team of helpers or specialists also gets workflows enabled, unless workflows were ruled out or cost has to stay low.

**Does the task have more than 25 pieces?** A session can hold only 25 child threads at one time. Reviewing 300 documents through a roster would mean working in batches, so a job of that size always calls for a workflow run.

**Is spending bounded?** Whenever dynamic workflows are on, set a session budget, since every agent taking part in a run uses tokens. Budget amounts are given in cents: "500" is $5.